A patent owner's licensing counsel has only a two-page brochure for a competitor's new pump, but detailed manuals for that competitor's older models. She is tempted to assume the new pump works the same way. The `/claim-chart` skill in Anthropic's litigation-legal plugin rules this out in its patent mapping step: "**No silent supplement.** Thin documentation means `needs-evidence`, not extrapolation from similar products." The label `needs-evidence` means the mapping can't be determined from available material. Where the brochure says too little about a claim element, the skill tells Claude to use that label and not to borrow facts from the older manuals. The open-question flag then names what would confirm the mapping, such as a teardown, source code, a deposition or an expert.